**Q: How many tools does the Superhuman Mail plugin for Claude expose, and which ones cover drafts and sending?**

The Claude marketplace listing for Superhuman Mail names 24 tools. Seven of them concern drafts and sending:

- `create_or_update_draft`
- `get_draft`
- `list_drafts`
- `discard_draft`
- `send_draft`
- `get_draft_send_status`
- `undo_send`

The first four deal with drafts themselves, and the last three with sending. The listing gives the tools by name only, without parameters. Drafting replies and sending email are both among the actions that it says users can perform from Claude, and Superhuman Mail is presented there as an email and calendar assistant for Gmail and Outlook.